SSE (server-sent events) carries the live events of a Claude Managed Agents session, and it has no replay. A stream re-opened after a dropped connection starts from "now", so every event emitted during the outage is missed, with no warning. Closing that gap is the client's job. On reconnect, the client fetches the full event history with `events.list()` before it consumes the new live stream. It also remembers each event ID it has handled, so that an event present in both the history and the stream is handled once.